To learn which Claude plugins can connect outward or run things on drivers' managers' laptops, a developer at a car-rental company unzips each one and searches the files. The Plugins API for Claude Enterprise organizations already summarizes this in `reach`, one value describing how far a version reaches on members' machines and beyond. It appears in the results of `GET /v1/organizations/plugins?limit=100`.

Two tests use it. The basic test flags `remote`, for example a plugin that declares an MCP server or a CLI. The stricter test flags anything other than `contained`, which adds `privileged` (hooks, monitors, LSP servers and similar), `null` (unclassified) and any value added later.

Both tests read the stored value. The server normally works that value out when a version is stored, under the rules of that time, so it can understate an older version's reach.